`session.usage` reports totals for the whole Claude Managed Agents (beta) session up to the moment of the event. It is a snapshot of cumulative usage and tracked list cost. The session's budget is included only if the session has one, so handlers need to allow for its absence. A budget's amount is expressed in cents, which means "500" is $5.